Workload Identity Federation (WIF) is a way for workloads to authenticate to the Claude API using short-lived OpenID Connect (OIDC) tokens. Those tokens are issued by an identity provider that your organization already runs, which can be AWS IAM, Google Cloud, or any OIDC issuer that complies with the standard. With WIF in place, the workload has no static secret that someone must mint, keep in CI, rotate, or worry about leaking.